After a CA certificate is registered for an MCP tunnel with `POST /v1/organizations/tunnels/{tunnel_id}/certificates`, a deprecated beta endpoint of the Claude Admin API, the response describes the new record. It gives an `id` such as `tcrt_01JmWq4ZxnBvR7tKpY2sLdH9`, the owning Tunnel in `tunnel_id`, a `fingerprint`, and the timestamps `created_at`, `expires_at` and `archived_at`. Its `type` never varies from `"tunnel_certificate"`. This response object is named `BetaOrganizationTunnelCertificate`.